Drafting a campaign complete with budget, placements, and audiences is one task a store team can hand to an agent on Claude. Repairing catalog data or listing content from the operator's own material is another, as is a daily digest that flags order exceptions, slow movers, and low stock. The agent's skill set spans marketing campaigns, pricing and promotions, catalog and listings, inventory and operations, and performance insights. Those five skills belong to the merchant agent in the open-source Claude for commerce blueprint.